A Business Associate Agreement (BAA) with Anthropic doesn't open this beta to those who handle protected health information (PHI). On Claude Platform, only organizations that process no PHI gain access by accepting the terms, with or without a BAA. On Claude Models on Google Cloud (Google managed) and on Amazon Bedrock, having a BAA means the offering isn't currently available. These limits apply to Enterprise Frontier Safeguards (EFS), Zero Data Retention for eligible organizations on Claude's most capable models.